The `discover-brand` skill, part of Tribe AI's Brand Voice plugin for Claude Cowork, has an error-handling rule for the case where zero platforms are connected. Claude is told to inform the user of two things: which platforms the plugin supports, and how to connect them. The skill's description names Notion, Confluence, Google Drive, Box, SharePoint, Figma, Gong, Granola and Slack as the platforms it searches.